**Q: I cloned anthropics/oncall-kit and found `templates/routines.md` full of curly-brace placeholders. What is it, and does the kit turn these on for me?**

It's a template of the standing work you give Claude in your incident channel: a set of paste-ready prompts called routines. Phase 4 of the `oncall-setup` skill fills in the placeholders with your channel names, your cadences and your bindings from `STACK.md`, the generated file that maps each capability (metrics source, log store, pager, code host) to the tool your channel has connected.

The kit does not turn them on. A human pastes each routine into the channel, because the kit never installs standing work the channel didn't see. Anthropic labels the repository a reference implementation that is not maintained and does not accept contributions.